Two engineers at a game studio, Sora and Ben, sometimes edit the same stored note. Sora wants her Terraform update to go through only if Ben has not changed the note since she last looked at it.

The note is an `anthropic_beta_memory` resource from the Anthropic Terraform provider, a text document at a path inside a memory store. Its optional `precondition` attribute states a condition that the memory must meet for the update to apply; the condition is an expected `content_sha256`, the SHA-256 hash of the stored content. If the condition fails, the request fails with HTTP status 409. Sora sets it to the hash she last read, so a 409 tells her the stored note no longer matches. Leaving `precondition` out makes the update unconditional, applied whatever the note currently holds.